**Incident review: a removed Claude Enterprise member reappeared**

**What happened.** An administrator first signed a departing analyst out everywhere with the Admin API's beta sign-out endpoint. The analyst signed in again minutes later. The administrator then removed the analyst with the Python SDK:

```python
import anthropic

client = anthropic.Anthropic()

removed_user = client.organization.users.remove("user_01AbCdEfGhIjKlMnOpQrSt")
print(f"id: {removed_user.id}")
```

The API confirmed the removal:

```json
{"type": "user_deleted", "id": "user_01AbCdEfGhIjKlMnOpQrSt"}
```

The next morning the analyst was listed as a member again.

**Why the sign-out didn't hold.** Signing out leaves the seat and the role in place, and nothing prevents an immediate new sign-in.

**Why the removal didn't hold.** The call, `DELETE /v1/organizations/users/{user_id}` with a `write:members` key, worked as designed: it ended the membership and returned the purchased seat to the organization's pool. The analyst's account in the identity provider, however, was still active. In that state, automatic provisioning can add a removed person back at their next sign-in.

**Corrective actions.**

- Stop treating sign-out as a way to keep someone out. The options for that are removal or, when the organization requires single sign-on, disabling the account in the identity provider.
- Don't leave the identity provider account active after a removal.
- Expect a disabled person to remain in the member list, since disabling only stops new sign-ins.

**Cases the procedure must also handle.** If the identity provider manages membership (SCIM), the `DELETE` request returns 400 and the member can be removed only in the identity provider. Members with an administrative role (`owner`, `membership_admin` or `primary_owner`) can't be removed through the endpoint at all.